In a newsroom's team-chat bot, editors type `/deep on` or `/deep off`, and the bot pushes a notice into Claude's history on every command, even with no question attached. Anthropic's orchestration mode example (Claude API, Python SDK) records the change and waits. `ModeAgent.set_mode` only updates flags; the notice travels with the next user turn as a mid-conversation system message, a `system` role entry that has to follow a user turn and needs a supporting model and platform.

```python
def set_mode(self, mode_on: bool) -> None:
    if mode_on == self.mode_on:
        return
    if not mode_on:
        if self._mode_announced:
            self._exit_pending = True
    else:
        self._exit_pending = False
    self.mode_on = mode_on
```

An exit notice is queued only when the mode was already announced, so `/deep off` before the first question produces none. An editor who types `/deep off` and then `/deep on` before asking anything cancels the pending exit, and no exit notice is delivered.